The `expires_at` field appears in the Admin API's List API Keys response and reports each key's expiration. It goes with the key expiration feature for Claude Platform API keys and Admin API keys. That feature also includes a reminder: when a key's lifetime is at least 7 days, Anthropic emails the person who created it before it expires.